**Is there a "refresh" or "flush" button for the OAuth metadata Claude keeps for an MCP tunnel connector? I'd like to force my edit through.**

No such control exists. In Claude Enterprise, Claude saves a copy of the OAuth metadata for a connector that uses an MCP tunnel, and you can't clear that copy. Your edit applies only when Claude reads the metadata again, which happens at a sign-in, so the fix is to wait for that reread.

The issuer and endpoints are an exception if you set them in a Tunnel OAuth configuration, where fields such as **Authorization endpoint** and **Token endpoint** are entered directly. The saved copy doesn't affect those values.